### Which attempt's grade and tokens go in the report?

**Asker:** Our Claude eval runner repeats a whole case after a failure. I keep only the last attempt, both its grade and its token usage, and discard the rest. Any objection?

**Answer:** Two. On grading, a runner that re-runs whole failed cases needs an explicit decision about which attempt's grade lands, and the default is strict: a case that passes only on retry is graded as a fail. Keeping the last attempt would record that case as a pass. On usage, there is no choice to make. Every attempt's usage is counted, whichever grade you keep, so the tokens from the discarded attempts belong in the totals.